**Auth library has an auto-link-by-email option. Turn it on for Sign in with Claude, or just upsert on email?**

Don't upsert on the address, and leave that option off unless the library obeys every account-linking rule of Sign in with Claude (beta). It must look up by the ID token's `sub` claim first. For a new `sub`, it must compare addresses by lowercasing only A to Z and requiring the whole strings to be identical. A matching account can be used directly only when `email_verified` is `true`. When that claim is absent, the user has to log in to the matching account once, even if the browser is already logged in to it. If the library misses any rule of this step, write the linking yourself.